Before a university department switches on Google account login for its Claude app, the cloud administrator, Mei-Ling, wants to write down exactly which permissions staff will be asked to grant, because she answers the questions when a consent screen appears.

The login in question is in-app Google sign-in in Claude Desktop on 3P with Google Cloud's Agent Platform (formerly Vertex AI), which is active when `inferenceVertexOAuthClientId` and `inferenceVertexOAuthClientSecret` are both set. The permissions are OAuth scopes, the named grants that an app asks for during Google's consent flow. By default, Claude Desktop requests four of them:

```
openid
email
profile
https://www.googleapis.com/auth/cloud-platform
```

The first three have short names, and the fourth is written as a full URL. Mei-Ling can copy this list into her notes as the default set that the app requests when a user clicks the button on the **Sign in with Google Cloud** page.